**A tool loop that answers one ID too many**

An agent loop that replies to every block carrying a tool ID will break once Claude starts searching its tool catalog, because the Claude API rejects a request that includes a `tool_result` for an ID like `srvtoolu_01ABC123`. That search has already been carried out on Anthropic's servers. IDs beginning with `srvtoolu_` mark `server_tool_use` blocks, which is how calls to the tool search tool show up on Claude 4.5 and later models. The loop should leave those IDs unanswered.